A section missing from a member's organization settings in Claude Enterprise is expected when that member hasn't been granted access to it. Claude displays just the sections the member is permitted to reach and leaves the rest out entirely. For members set to the "Custom" role, what controls this visibility is the set of admin permissions on the custom roles assigned to their groups.